**Refusal fallback middleware: registration order**

The client-side refusal fallback middleware in the Claude SDKs (beta) sends its retries onward from its own position. A retry passes through only the middleware registered after it, so anything registered earlier doesn't see the retry. Register it on the client. That placement lets it receive the request before a cloud platform's client rewrites it, which matters when you call Claude through such a platform.